**Catching stale or internal numbers in CRM-based decks**

Pipeline figures move daily, so a deck that Claude generated from CRM reports may be out of date by the time you present it. That is why the first thing to inspect is the pull date cited in the slide footers; when deals have moved since, have Claude rerun the report. After freshness comes accuracy: stages, totals and risk flags should match the CRM and your own judgment of each deal. Finally, strip out internal figures like deal size and pipeline coverage before a customer sees anything. These three checks form the recommended review order.